A hedge fund trader remembers seeing a price target mentioned early in a long AI research session and asks why it is absent from the finished preview. Under the earnings-preview-single skill in the S&P Global plugin, in Anthropic's financial-services repository, a data point that is not in the intermediate files under `/tmp/earnings-preview/` should not appear in the report. The skill requires every number, quote, source URL and MCP function call reference (the record of which data-tool call returned a value) in the HTML report to come from those files, not from memory of earlier conversation turns. Its stated reason is that earlier context may have been compressed or summarized and "WILL contain errors if relied upon." He can check whether the item was saved by reading the search findings file:

```bash
cat /tmp/earnings-preview/kensho-findings.txt
```